**Callbacks that miss the start of a resumed conversation**

Amara's customer-support tool picks up yesterday's conversation when a ticket reopens. Now and then her logging callbacks miss activity from the first moments of the reopened session, as if work began before they were in place.

She should upgrade the Claude Agent SDK for TypeScript to version 0.3.321 or later. That release improved `resume` and `continue`, which pick up an earlier session, on the Claude Code binary bundled with the SDK. The `initialize` request is read during boot, so start-up work is less likely to run before the app's hooks, the callbacks it registers for events, are in place.

Two limits matter. The improvement was made for the bundled Claude Code binary, so Amara should check that her tool runs that one. It also makes the early work less likely, which is not a guarantee, so her code should still tolerate an occasional miss.